Seeing which person made a Security posture attestation in Claude Enterprise can be done with a single scope, as long as the endpoint returns that information for the organization. No second scope has to be added to the Enterprise Admin API key. The scope that suffices by itself is the read-only audit scope, `read:org_audit`, which only the primary owner can select.